Whether a retailer's leadership treats AI as an IT project or backs it from the top affects how ready the company is for AI. A CEO who champions AI under a multi-year commitment earns 5 or 6 points, an interested CEO facing competing priorities earns 3 or 4, and an organization that sees AI as an IT project earns 1 or 2. Anthropic uses this scale for the executive commitment dimension of the readiness matrix in its Enterprise AI Transformation Guide for Retail.